**My stream handler prints `delta.text` for every `content_block_delta` from Claude. Will enabling citations break that assumption?**

Yes, because not every delta holds text once citations are on. The Claude API supports citations in streaming responses and delivers them inside `content_block_delta` events, the same event type that carries `text_delta`. The difference is in `delta.type`, which is `citations_delta` for a citation:

```sse
event: content_block_delta
data: {"type": "content_block_delta", "index": 0,
       "delta": {"type": "citations_delta",
                 "citation": {"type": "char_location", "cited_text": "...", "document_index": 0, ...}}}
```

Branch on `delta.type` before reading any other field. A `text_delta` has `text` to print, while a `citations_delta` has a `citation` object to attach to the current text block.